**What an Anthropic federation rule does at token exchange**

An Anthropic federation rule, readable in Terraform through the `anthropic_federation_rule` data source, binds an external OIDC identity to Anthropic. It evaluates its match conditions and mints an OAuth access token for the resolved target. Each minted token is scoped to a single workspace where the rule is enabled. If the rule is enabled for more than one workspace, the caller picks which one at exchange time.